An IT administrator sets up laptops for new engineers and checks their Claude Code tool connections by opening a session and asking Claude which tools it has. She wants a quicker, more direct test.

The connections are MCP servers, programs that give Claude tools. In the terminal, this command tries to connect to every one of them and reports each status:

```bash
claude mcp list
```

- `✔ Connected` means the server started and is ready to use.
- `✘ Failed to connect` means the server didn't start.
- `⏸ Pending approval` means the server comes from the repository's `.mcp.json` file and the user hasn't approved it yet.

An engineer who is already inside a Claude Code session can type `/mcp`, which marks each MCP server with ✔ if it's connected or ✘ if it failed to connect.